Lena is making a key for an internal reporting tool, but the list of permissions doesn't include `read:compliance_activities`, the one the tool's developer asked for.

She is working in the parent organization console at admin.claude.com, part of centralized management (in beta on Enterprise plans). On the API keys page, above the keys, is the Compliance API switch. If compliance scopes don't appear while she creates a key, she turns that switch on first.

The switch is company-wide. It turns the Compliance API on or off for every child organization under the parent, and turning it on also turns on compliance event logging for every one of them. While the switch is off, existing API keys can't use compliance scopes, so turning it off later would cut her tool off from the Compliance API.